Brex is listed in the Claude marketplace, at claude.com/marketplace/plugins/brex, under the tagline "Intelligent finance automation". The integration connects Brex to Claude for automating a company's finances. Its page carries an "Add to Claude" link and names ten tools, among them `list_my_expenses` and `get_expense_policy`. The description speaks to two audiences inside a company: the finance team and its employees.